**Q: People using my app often read for ten or fifteen minutes before replying. Is there a longer-lasting prompt cache on the Messages API, and is it worth paying for?**

There is a one-hour cache. The five-minute cache expires five minutes after the start of the most recent request that used it, which is too short for your users. Add `"ttl": "1h"` to `cache_control`. With automatic caching in the Python SDK, the argument to `messages.create()` becomes:

```python
cache_control={"type": "ephemeral", "ttl": "1h"}
```

Whether it pays off depends on reuse. Writing to the one-hour cache costs twice as much as normal input, so you save money only if at least two later requests read the cached text.